Once a response has been generated and the prompt and response are written to the customer's bucket, Anthropic promptly deletes them, and the stored data falls under the customer's access policies and audit logging. The customer supplies storage for three categories: encrypted Sealed Safety Data, readable Transcripts, and Safety Correspondence, which never holds prompts and responses. This is how the Enterprise Frontier Safeguards (EFS) beta works on Claude Platform on AWS.